Free tokens would be welcome at a ticket-resale platform, and the cost spreadsheet seems to show some: one service tier has millions of tokens and a computed price of zero, which drags the average rate suspiciously low.

Those rows belong to the `priority` service tier. In the Usage and Cost Analytics API, the token cost of `priority` rows reads zero, so dividing `GET /v1/organizations/analytics/cost` amounts by `GET /v1/organizations/analytics/usage` token counts produces a meaningless rate for them. The fix is to group both reads by `model` and `service_tier`, which separates the tiers, and then drop every `priority` row before dividing. The remaining rows give realized per-token rates, with amounts in cents and `/cost` also grouped by `token_type` so each cost meets its matching token count.